Stage-crew requests from a Hamburg concert venue have to reach a touring band's manager in Korean. The developer's prompt says only "translate this", and a cleanup script stands by to strip any introductory sentence before the text is forwarded.

A more explicit instruction serves better. To translate between two specific languages with Claude, the prompt should name both the language being translated from and the one being translated into. It can also limit the reply to the translated text.

```python
import anthropic

client = anthropic.Anthropic()

message = client.messages.create(
    model="claude-opus-5-6",
    max_tokens=1024,
    system="Translate the user's message from German to Korean. Respond with only the translation.",
    messages=[{"role": "user", "content": "Wann beginnt der Soundcheck?"}],
)

print(message.content)
```

This Python SDK call places the instruction for Claude Opus 5.6 in the system prompt. Its first sentence fixes the language pair, and its second asks for nothing beyond the translation.